A developer who wants one design to handle varied inputs, and to move between domains mainly through prompt edits, is looking for two properties. The first is that a planning model works out a suitable approach separately for every input it receives. The second is that rewriting the prompts carries the system over to a new subject area with ease. The Claude Cookbook (December 19, 2024) calls these adaptability and flexibility and lists them among the benefits of the orchestrator-workers pattern, where an orchestrator LLM delegates subtasks to worker LLMs.